**Am I right that tool use shows up in the prompt engineering tutorial too, not only in Anthropic's separate tool use course?**

Yes. The appendix of Anthropic's Prompt Engineering Interactive Tutorial, titled "Beyond Standard Prompting", includes Tool Use as one of its three topics. The other two are Chaining Prompts and Search & Retrieval. The appendix comes after the tutorial's 9 chapters and is described as covering even more advanced methods. Separately, the anthropics/courses GitHub repository has a full Tool use course, fifth in the suggested order, on implementing tool use in workflows with Claude.